**Q: I'm new to PingOne admin work. How can I tell for certain whether provisioning and login are sending Claude different emails?**

Compare the two mappings inside the Claude app in PingOne Admin. This check is for Claude Enterprise plans and Console organizations that use SCIM provisioning.

1. Go to Connections → Applications → [Claude app] → Attribute Mappings. Find the attribute mapped to `emails[primary].value` or `email`, and note which PingOne user attribute feeds it. That is the SCIM side.
2. In the same app, open the SAML or OIDC tab, find the attribute or claim mapped to `email`, and note its source attribute. That is the SSO side.

If the two point to different PingOne attributes, the mismatch is confirmed.